**Does `multiagent` still merge on update if `coordinator` is involved?**

No. For an agent in Claude Managed Agents (beta), the `multiagent` block, which configures handing work to other agents, merges on update only when the stored block and the incoming block are both of type `multiagent_20261001`. As soon as either one uses the `coordinator` type, the update overwrites the stored block as a whole. Settings missing from your request take their defaults, and the earlier values are not carried over.

This covers updating a `coordinator` block with another `coordinator` block, and also switching types in either direction. When moving an agent from `coordinator` to `multiagent_20261001`, send every setting whose default you don't want.